**Decision Guide: Does the Hive Plugin for Claude Fit the Job?**

These questions help a Hive user judge whether the Hive plugin, which connects Claude to a Hive workspace, matches the work at hand.

**1. Does the work involve records the plugin covers?** Claude can find and update projects, actions, comments, approvals, goals, resources, timesheets and CRM (customer relationship management) records through the plugin. The marketplace listing adds "and more," so a record type missing from those eight may still be covered, and the tool names are the next place to check.

**2. Does the job match an intended use?** The plugin is meant for three things, all without switching tools:
- answering questions about current work
- creating or updating records
- moving workflows forward

**3. Is it finance work?** The listed tools include several whose names refer to finance. Match the need to the name:
- For retainer agreements, look at `activateFinanceRetainerAgreement`.
- For source connections, look at `activateFinanceSourceConnection`.
- For notes on finance records, look at `addFinanceRecordNote`.
- For expense, journal or purchase order lines, look at `addExpenseLine`, `addJournalLine` and `addPurchaseOrderLine`.
- For worksheet lines, there are two names, `addWorksheetLine` and `adjustWorksheetLine`.

If the answer to the first two questions is yes, the job falls within what the listing describes. The listing gives tool names only, so a name indicates a subject but does not spell out the tool's inputs or exact behavior.